How can a hillclimb eval report on Claude Platform list metrics that nobody declared? The built-in adapter does not insist on a `metrics` entry in `_state.json`, one of the files it reads from disk. When that entry is missing, the metrics are derived from the union of the `grade` keys, so a key used by only some grades still counts. The inference takes place inside `adapter.load()`.